**Q: We inherited four small apps: a Deno service, a .NET library, a PHP site, and a Ruby worker. What should I expect from the Claude SDK for each?**

All four are served by official Anthropic client SDKs. The TypeScript SDK supports Deno, as well as Node.js, Bun, and browsers. For the .NET library, the C# SDK targets .NET Standard 2.0+ and integrates with `IChatClient`. On the PHP site you will work with value objects and the builder pattern. The Ruby SDK gives your worker Sorbet types and streaming helpers. Beyond those language-specific traits, each one is a general-purpose Messages API client with built-in streaming, retries, error handling, and OpenTelemetry tracing.